A 3840x2160 px image costs 4,784 visual tokens (28×28-pixel patches) on high-resolution Claude 4.7 and later models, after being reduced to 2576x1449 px. A 1920x1080 px image passes unchanged there for 2,691 tokens, yet other, standard-tier models process it at 1456x819 px for 1,560 tokens. The mechanism is automatic downscaling: exceeding either the long-edge or the visual-token limit normally makes Claude use the biggest proportional size within both, bounding the cost.